A brewery's production assistant has a home-made helper that greps through 200 tool names so that Claude can find the fermentation or bottling tool it needs. The developer wants to stop maintaining it.

The regex variant of the Claude API's tool search tool does this matching on the server, on Claude 4.5 and later models. It takes one entry in `tools`, shown with the Python SDK:

```python
import anthropic

client = anthropic.Anthropic()
response = client.messages.create(
    model="claude-opus-5-6",
    max_tokens=2048,
    messages=[{"role": "user", "content": "How warm is tank 4?"}],
    tools=[
        {"type": "tool_search_tool_regex_20251119", "name": "tool_search_tool_regex"},
        {
            "name": "get_tank_data",
            "description": "Read sensor values for a fermentation tank",
            "input_schema": {
                "type": "object",
                "properties": {"tank": {"type": "string"}},
                "required": ["tank"],
            },
            "defer_loading": True,
        },
    ],
)
```

With this variant, Claude fills the `pattern` field of its search input with a Python `re.search()` pattern instead of a natural language query. Upper and lower case match alike, and a pattern can be 200 characters long at most. The `defer_loading` flag holds `get_tank_data` out of context until a search finds it.